**Q: I turned off content capture for Cowork monitoring, yet events still show file paths and user emails. Is the setting broken?**

It isn't broken; those fields count as metadata rather than content. Cowork's OpenTelemetry event metadata includes `workspace.host_paths` and, on first-party deployments, `user.email`. The two content capture controls, the **Content capture** checkboxes in **Organization settings > Data and privacy** and the `otlpContentCapture` managed configuration key deployed to devices, choose content such as prompt text, response text, and tool inputs. Neither one controls these two metadata fields, so changing either setting won't remove them from the events your collector receives. Cowork monitoring is available on Team and Enterprise plans.